**Q: Our parent organization is enrolled in Centralized Management for Claude. Where do cross-organization keys live, and who can manage them?**

Keys that work across all organizations under the parent are created and deleted at admin.claude.com, on the API keys page under **Identity and access** (https://admin.claude.com/api-keys). The parent also has to include a Claude Enterprise organization. Which role you need follows from the key's scopes, meaning the permissions it holds:

| Key's scopes | Role required |
| --- | --- |
| Compliance API scopes | Parent organization owner |
| Group scopes only | Parent organization owner or admin |

A parent organization admin can therefore handle a key limited to group scopes, while a key carrying Compliance API scopes needs the parent organization owner.